If a staffed central team already owns how internally built tools get made and scaled, an organization on Claude Enterprise can run Claude customizations (skills and plugins) through that team too. The team does all the building and vetting, which keeps what members install up to standard but slows how fast it spreads. The settings are Skill sharing off, Publishing "Off", and Owner provisioning as the only route, and the posture is named "Centralized".